Midday seemed a fine time to rerun permission checks for an auction house's lot-listing agents, since a dedicated test agent would be making all the calls. The engineer assumed that the working agents would not notice. They run in a self-hosted Claude Managed Agents deployment, with a Keycloak realm accepting the workload authorization grants that it signs.

The assumption holds for only one of the four test changes. Removing a role is done on the test agent's own user. The other three can stop any agent:

* changing the MCP server's URL in every scope's mapper
* changing the **Custom audience mapping** value
* replacing the `jwt-claim-enforcer` executor's claim name with one that grants lack, such as `platform_test`

The tests have to be repeated after any upgrade, so the engineer schedules that run for a time when no agent works, and undoes each change after its call.